**Q: An async Claude stream in Java gives me no pipeline to hook into, only a callback. How do I collect the final message there, and when is it ready to read?**

Record the events inside the callback. With the Anthropic Java SDK's asynchronous streaming, the `MessageAccumulator` helper goes in the lambda that you pass to `subscribe()`, in place of the `peek()` step used for synchronous streams. You can chain `.contentBlockDelta()` straight onto `accumulate(event)`, so one expression both records and prints.

```java
MessageAccumulator messageAccumulator = MessageAccumulator.create();

client.async().messages()
    .createStreaming(createParams)
    .subscribe(event -> messageAccumulator.accumulate(event).contentBlockDelta().stream()
        .flatMap(deltaEvent -> deltaEvent.delta().text().stream())
        .forEach(textDelta -> IO.print(textDelta.text())))
    .onCompleteFuture()
    .join();

Message message = messageAccumulator.message();
```

Order matters at the end: wait on `.onCompleteFuture().join()` first, and read `messageAccumulator.message()` only after that. Here `createParams` is a `MessageCreateParams`.